Readers should never have to guess what a chart's numbers mean, so its axes carry labels. Uncertain data is drawn with ranges, confidence intervals or error bars, and charts set up for comparison keep consistent scales by sharing one axis range. These three requirements fall under accuracy in the data-visualization skill, which Anthropic distributes with the Data Analyst plugin in the anthropics/knowledge-work-plugins repository.